**Code review notes: agent migration from Claude Opus 4.7 to Claude Opus 5.6**

*The pull request changes a Messages API agent's model to `claude-opus-5-6`. The reviewer's comments follow.*

**On the handoff step.** After tool results come back, this agent sends a system message containing a handoff note. For Claude Opus 5.6, please add an introductory line to that message. The same goes for the branch that sends a decision in a system message after tool results. Every starting model has this item, so it is not specific to Claude Opus 4.7.

**On response parsing.** The parser assumes that each reply includes text. Our agent has the model answer through a tool, so we need a path for Claude Opus 5.6 responses with no text at all.

**On request headers.** The beta headers were carried over unchanged. Coming from Claude Opus 4.7, we should drop the ones that Claude Opus 5.6 has no need for. Projects on Claude Opus 4.6, Opus 4.5 and Opus 4.1 have the same cleanup.

**On context editing.** This agent uses context editing, and I see no test showing that it saves tool results. Please add one. That check is called for when leaving Claude Opus 5.5, Opus 5, Opus 4.8, Opus 4.7, Opus 4.6, Opus 4.5, Opus 4.1, Sonnet 5.5 or Sonnet 5.

**Optional.** Since the workload is agentic, consider a trial of task budgets. They are a beta feature, suggested for moves from Claude Opus 4.8, Opus 4.7, Opus 4.6, Opus 4.5 or Opus 4.1.